**Q: In Anthropic's agent-sdk-workshop customer-support breakout, where should I spend my tuning time? I figured the sub-agents matter most.**

The system prompt is the part the breakout singles out as most interesting, because support agents succeed or fail on their escalation judgment. One setting to vary is the escalation threshold, the rule for when the agent hands a ticket on instead of resolving it. Compare these two instructions:

- "Escalate anything involving Enterprise customers"
- "only escalate if the KB has no answer"

Here KB means the knowledge base of documented fixes. Ticket T-1048 is a good place to see the difference: it is an Enterprise SSO problem that is probably a common misconfiguration, but the customer is a churn risk. Swapping sub-agents is also a suggested experiment, alongside prompt tuning.